**Learning from peer nonprofits before drafting**

Before writing its own AI rules, an organization can look at what its peers already do. In Claude Academy's example, a youth mental health nonprofit wants to see which governance frameworks are appearing across the sector and which safeguards others have put in place, especially groups that serve young people or vulnerable populations. Its prompt therefore opens the work by telling Claude to gather sample policies from other nonprofits with Research.